**To save work, I cache Claude API user profiles and skip any with an unchanged timestamp. Will I still notice bans?**

You can miss them. Changes to `enforcement_status` and `enforcement_actions`, the two fields that report Anthropic's restrictions and bans, don't reliably update `updated_at`. An action can open or end while the timestamp stays put.

Compare the fields themselves. At regular intervals, list user profiles with `enforcement_status[]=restricted` and `enforcement_status[]=banned`, page until `next_page` is `null`, and check both fields against what you saw last time. A profile that drops out either shows no open action or was deleted. Anthropic sends no webhook events for these changes, and on Claude Platform on AWS the fields don't always report actions.